Code in the Anthropic SDK for Java that reads a request or response body and then also sends or returns it must call `buffered()` beforehand. On any path that retries or throws, a client, backend or interceptor must either return or close the `HttpResponse`. A reviewer who finds either requirement unmet reports it as Important, as directed under "This repository's own rules" in the REVIEW.md of anthropics/anthropic-sdk-java.